# Design note: mirrored request headers (SEP-2243) in the MCP Inspector

**Background.** The modern era of MCP (the 2026-07-28 revision) standardizes a set of `Mcp-*` HTTP headers and a richer JSON-RPC error taxonomy, under SEP-2243 and SEP-2575. SEP-2243 also gives tools an `x-mcp-header` annotation. Placed on an argument, it asks a Streamable HTTP client to copy that argument's value into an `Mcp-Param-*` request header.

**Valid annotations are shown with the tool.** In the Inspector's **Tools** tab, the detail panel gains a "Mirrored request headers (SEP-2243)" section listing the mapping, such as `city -> Mcp-Param-City`.

**Invalid annotations are explained, not hidden.** A header name like `"Bad Header"` contains a space and is therefore not a valid RFC 9110 token. A conforming client MUST drop such a tool from `tools/list`. The Inspector shows why the tool was dropped: it appears struck through in the sidebar beneath an "Excluded (SEP-2243)" divider, and hovering reveals the reason.

**The Inspector does the mirroring.** On a modern connection, all three Inspector clients turn annotated arguments into `Mcp-Param-*` headers themselves. The web client differs in where this happens. Its Node backend issues the upstream request and attaches the headers, so the server receives them although the browser never sends them.

**Two tabs split the evidence.** The **Network** tab presents HTTP, with mirrored `Mcp-*` headers highlighted and sentinel values decoded. The **Protocol** tab presents JSON-RPC and gives each spec error its own rendering instead of a generic failure. To check that a value was mirrored, look in Network.

The test config `test-servers/configs/xmcpheader-modern-http.json` in the Inspector repository reproduces both the valid and the excluded case.